A developer who expects an environment's network setting to constrain the web tools in Claude Managed Agents needs to check which option is selected. Just one of the `networking` choices has that effect on `web_search` and `web_fetch`, the web tools of the prebuilt `agent_toolset_20260401`. That choice is `limited`, and the others leave the two tools unrestricted by networking.